**Our datacenter lease ends next month, and one of the three places our Claude Enterprise MCP tunnel runs is in it. Must we rebuild the tunnel and its connectors?**

No. Each cluster or host that serves the tunnel has its own install of the tunnel stack, and you can take out one install while the tunnel and its connectors stay in place. A request can arrive at any connected tunnel client, so your two remaining installs can receive it. The single-install removal procedure is written for this case.

The exception is the final install. If the one you plan to remove is the only one left, skip the single-install procedure and remove the tunnel instead.